**Q: The tracker Claude built shows someone stuck on an approval for days. How do I find out what's really been going on without reading every thread myself?**

Stay in the same Claude.ai conversation and ask for a deep dive on that blocker. Claude can find every mention of it across Slack, email and meeting notes in your connected tools and lay out the full context. A follow-up prompt can look like this:

```
The tracker shows Lisa's been blocked on approval for 4 days. Find every mention of this blocker across Slack, email, and meeting notes. I need to see the complete escalation history and current status.
```

This request covers both how the issue was escalated over time and where it stands now.